A museum audio-guide writer in Go sets `speed` on every Claude request and lists two backup models for declined scripts. The developer wants the first backup to run without `speed` and asks whether the second will inherit that removal.

It won't. The client-side refusal fallback middleware (beta) builds each retry from the original request plus exactly one entry of its fallback list:

```json
[
  {"model": "claude-opus-5", "speed": null},
  {"model": "claude-sonnet-5-5"}
]
```

In the first entry, `model` has a value and replaces the request's model, while `null` removes `speed`. The second entry omits `speed`, so the original value returns. Inside `output_config`, the same replace, remove and keep rules apply to each subfield separately.

On streaming requests, Python, Go and PHP apply all entry fields, while TypeScript, C#, Java and Ruby apply only `model` and `speed`.